**Is it safe to put Claude token refreshes behind our generic retry queue?** *It replays the original request body for up to ten minutes. Harmless, I figured, since a stale token would just be rejected.*

It can cost you the customer's tokens. Refresh tokens in Claude Platform OAuth (beta) work once. On a `billing:attribution` connection, which bills a customer's Claude organization, each refresh returns a new `refresh_token` that replaces the one you sent.

Suppose the first attempt succeeded and your queue replays the same body two minutes later. A replaced refresh token that is sent again more than 30 seconds later revokes the connection's tokens, the current access token included. Save the new `refresh_token` from each response, use it for the next refresh, and keep delayed replays away from this call.